**Which Claude Desktop version got the admin setting for persistent tool approvals?**

*I manage Claude Desktop for my team and need the key that controls persistent tool approvals. What is it called, and when did it ship?*

The key is `mcpPersistentAlwaysAllowEnabled`, a boolean labelled "Allow persistent tool approvals". Claude Desktop v1.24012.9, released on 2026-07-24, added it. Use that name when you deploy through MDM (device management, by plist or registry). For a local configuration file or bootstrap remote configuration, the same setting sits under the `mcp` object with a shorter name:

```json
{
  "mcp": {
    "persistentAlwaysAllowEnabled": true
  }
}
```

The value is `true` or `false`. The `mcp` prefix of the MDM name becomes the parent object in JSON.